**"Add custom connector…" in Claude Tag's MCP Connector type**

**Add custom connector…** registers a new connector from the Claude Tag custom connector form when the credential type is **MCP Connector**. That type connects Claude to a connector from the organization's connector library, so the new connector is added to the library on the **Connectors** page at `claude.ai/admin-settings/connectors`, not only to Claude Tag. Removing the Claude Tag connector later leaves the library entry in place.